**I typed `client.vaults` in the Python SDK for Claude Managed Agents and expected it to be there. Where do the vault methods live, and do the names carry over to Go?**

Look under the `beta` namespace, where all Managed Agents resources sit. Vaults, the stores for credentials that Anthropic manages for you, are at `client.beta.vaults`, and the secrets inside them are at `client.beta.vaults.credentials`. Each has `create`, `retrieve`, `update`, `list`, `delete` and `archive`. TypeScript uses identical method names.

Go differs in more than capitalization. Vaults are under `client.Beta.Vaults`, and two verbs change: creating is `New` and retrieving is `Get`.

| Python / TypeScript | Go |
| --- | --- |
| `vaults.create` | `Vaults.New` |
| `vaults.retrieve` | `Vaults.Get` |

The remaining Go vault methods are `Update`, `List`, `Delete` and `Archive`.